**Decision guide: which setting controls approvals for Claude's Gmail connector?**

The Gmail connector lets Claude change your mailbox, for example by sending a message or moving one to Trash. The control to use depends on where you are working and what you want.

**Your message box has a Permission mode setting, and you want to approve every change.** Choose **Manual**, which may be worded **Manually approve**. Check it before requesting a change, because new conversations can start in **Auto**, where Claude can act without asking. On Claude for iOS and Android, the setting is found by selecting **+**.

**Your message box shows Chat and Cowork, and you started in Chat.** That conversation has no **Permission mode**. Claude follows the connector's **Tool permissions** there, so those are the settings to check.

**You want to set a rule for one Gmail tool.** Go to claude.ai/customize/connectors/yours, select **Gmail**, and find **Tool permissions**. The options work as follows:

| Option | Effect |
|---|---|
| **Needs approval** | This is the starting value for tools that make changes. |
| **Always allow** | Claude can use the tool without asking until you select **Needs approval** again. |
| **Blocked** | The tool is turned off. |

**Claude is asking, and you want to approve only this change.** Read the request and select **Allow once**. The approval covers that change alone, and the next one brings a new request.

**You are on a Team or Enterprise plan.** An Owner or Primary Owner can limit these choices. On those two plans, Claude can also still ask before it changes email, even when a tool is at **Always allow** or the conversation is in **Auto**.